Partial completion is possible when a Compliance API delete fails in a certain way. Take a call that removes a project in the new projects experience, or one of that project's files. The server may have carried out some of the deletion, or all of it, before the error came back, which leaves the client as uncertain as a timed-out request would. The right handling matches that uncertainty: retry as after a timeout. The response that signals this state is a 503 carrying no error code in `error.details.error_code`.